An existing `budget` on a Claude Managed Agents (beta) session is not fixed for the session's lifetime. This object, which sets a hard ceiling on the session's list cost, can be changed later, and it can also be removed. Adding one follows a stricter rule. A budget can be attached only when the session is created, so a session that was created with no budget can't be given one afterward.